**`credential_host_restricted`: rules for changing the blocking entry**

Once you've found the domain entry behind `credential_host_restricted` (`400`) on a credential request to the Claude Tag API (beta, Claude Enterprise only), change it only if removing the block is safe everywhere that entry's Bundle applies. Then:

1. Update the entry to list only the hosts that must stay blocked.
2. Replace any wildcard that covers the host you need.
3. Delete the entry if no hosts need to stay blocked.

When the API refuses the update or deletion, make the change in claude.ai.